**Our current model keeps beating the candidate on reference-match scoring. Could the eval itself be tilted?**

It could, so check where the gold came from. Gold means the expected outputs that reference-match scoring compares each response against. If a model under comparison produced them, the score rewards imitating that model. The clearest case is a migration of a Claude app where the incumbent model wrote the references: the candidate is measured on how closely it resembles the model it would replace. State that bias openly, then prefer a rubric judge, which grades against written criteria, or a pairwise judge, which compares two outputs. Alternatively, have a human verify a sample of the gold first.